**A custom status line vanishes in a freshly cloned folder**

Priya, a backend developer, clones a client's repository and opens Claude Code there. The custom info bar she set up is gone, and typing `@` no longer uses her own file picker. She hasn't trusted the folder yet.

Two settings are involved: `statusLine`, her custom status line, and `fileSuggestion`, her custom command for `@` file suggestions. Claude Code turns both off entirely in two cases. One is an untrusted folder, judged by the same workspace trust rule that applies to hooks in settings files. The other is when managed settings, the ones an organization deploys, set `disableAllHooks`.

Claude Code runs this "off entirely" check first. Only afterward does it decide whether to narrow the two keys to managed settings. Priya should therefore look at folder trust and at a managed `disableAllHooks` before investigating anything else.